`context.notify` tells the user that the `forward_bugs_to_engineering` action has done its job. In this example one-click action from the TypeScript email-agent demo (anthropics/claude-agent-sdk-demos), the handler calls the `ActionContext` method with the text "Bug report forwarded to engineering team" and `type: "success"`. The notification's own `priority` option is derived from the bug's priority string: "high" if it starts with "P0" or "P1", and "normal" in every other case.

```typescript
context.notify(`Bug report forwarded to engineering team`, {
  type: "success",
  priority: priority.startsWith("P0") || priority.startsWith("P1") ? "high" : "normal"
});
```